**A thin tool-calling loop with no persona in the Claude Agent SDK**

Some applications need Claude only to call tools, with every behavioral instruction carried in the user prompt and no persona for the agent. For that design, the Claude Agent SDK asks for no configuration: leave out `system_prompt` in Python or `systemPrompt` in TypeScript. The agent then gets tool-calling support and nothing else, so the security and safety instructions of the `claude_code` preset (Claude Code's CLI prompt) are absent along with the rest of that preset. This fallback is called the minimal default system prompt.